`TranscriptsRolePolicy` and `ReviewRolePolicy` are where the CloudFormation template keeps the permissions of the `transcripts` and `review` IAM roles. You need them when you create the roles for Enterprise Frontier Safeguards (beta) customer-owned storage on Amazon S3 with your own tooling. In the Claude Console's **Connect storage** dialog, the **Create in AWS** step has a **Your own tooling** option that lists role ARNs. Make one role per ARN, named exactly as the ARN names it, and copy that role's whole trust policy and its permissions from the template.